A small tutoring company wants video lessons on its website. One front-end developer there works in Vue.js, a contractor prefers Angular, and neither wants to build call controls from nothing. Before choosing, they want to know whether a working example exists for the framework each of them uses.

The Zoom plugin in the anthropics/knowledge-work-plugins repository answers this in its video-sdk skill. That skill's reference on the Video SDK UI Toolkit, a pre-built, low-code video chat UI powered by Zoom Video SDK, lists sample repositories for four web frameworks: React, Angular, Vue.js and Vanilla JS. Both developers are covered, since Vue.js and Angular are each on the list. A teammate using React, or writing plain JavaScript with no framework, would also find a matching sample among the four.